# Worked example: HR needs a summary and no memo exists

An in-house employment lawyer uses the Employment Counsel plugin (`employment-legal`) from Anthropic's claude-for-legal GitHub repository. An internal investigation has taken place, and the lawyer wants to tell HR about it without handing over the full privileged work product. The plugin's `investigation-summary` skill is meant for this situation. It drafts a stripped-down, audience-specific summary from the privileged investigation memo, and it offers versions for HR, for leadership and for outside counsel.

The lawyer asks for the HR version:

```
/employment-legal:investigation-summary [matter name] hr
```

In this example the investigation memo has not been written yet. The skill anticipates the gap with a single instruction to Claude: "If no memo exists yet, offer to draft the memo first." The lawyer accepts the offer, and the matter now has a memo to summarize.

With the memo in place, the HR summary can be drafted from it. Suppose the memo records the attorney's mental impressions, explains the methodology used to assess credibility, and analyzes legal exposure. The skill instructs that none of those three things may appear in an HR summary, so all of them are to stay out of the draft.

The result goes back to the lawyer. The plugin's README treats each output as a draft for attorney review, with a lawyer reviewing, verifying and deciding.